**An idle between a run's end and the agent's reaction**

Occasionally a Claude Managed Agents (beta) session goes idle after a dynamic workflow run ends but before the agent has dealt with the outcome. That idle can carry `requires_action` or `retries_exhausted`, or the notice that tells the agent about the ending can be held by an interrupt or by the budget. These are departures from the usual pattern, in which the session keeps reporting `running` past the run's end while the agent takes its turn on the ending notice.